A renovation-estimating agent written in C# prices jobs by calling supplier and labour-rate tools. Its developer is about to discard the SDK's automatic loop, since she assumes that once it starts she can't touch anything until the final answer appears.

The Claude SDK tool runner (beta) is more open than that. It does run the agentic loop (call the API, execute the requested tools, return results, repeat), but each iteration yields the assistant message before the tools run, and her code can step in at that point. The runner's hooks cover intercepting errors, modifying tool results, retrying a turn with changed parameters and bounding the loop with `max_iterations`. Many control needs therefore don't require a hand-written loop.

Human-in-the-loop approval is the exception. If a contractor must sign off on each action, the manual agentic loop is the recommended choice.